**Q: What kind of requests does Anthropic actually mean when it calls the Claude Messages API eligible for zero data retention? I'd like the exact wording.**

The wording is "Standard API calls for generating Claude responses." It describes the zero data retention (ZDR) eligibility of the Messages API, whose applicable endpoint is `/v1/messages`. A basic request in the Python SDK is that kind of call:

```python
import anthropic

message = anthropic.Anthropic().messages.create(
    model="claude-opus-5-6",
    max_tokens=1024,
    messages=[{"role": "user", "content": "Hello, Claude"}],
)
print(message)
```

The description is only part of the entry. The ZDR status itself reads "Eligible (restrictions apply to Covered Models)", so the model you name in the request matters as well as the type of call.